A Windows or Linux device may block the `ssh-keygen` located next to the program that `sshClientPath` names. When Claude Desktop connects an SSH remote session with its built-in client, that block causes an error, and the fix is to let the program run. Its location is on the `ssh-keygen:` line of the card's details. Users meet this cause as the card "Ask your IT team to fix the configured SSH program", or, in the connection test, as "The SSH program your organization configured can't be used".